**I monitor my scheduled agents by watching for auto-pauses. Can turning on async tools cause failures that slip past that check?**

Yes. In Claude Managed Agents (beta, header `managed-agents-2026-04-01`), setting `async_tools: {type: "enabled"}` on a scheduled deployment gives each run's session async tools. When a run can't have them, it fails with `session_creation_rejected_error`, and the deployment does not pause. A monitor that looks only for pauses will miss this, so also list failed runs, as in this Python SDK example:

```python
for run in client.beta.deployment_runs.list(deployment_id=deployment.id, has_error=True):
    print(run.created_at, run.error.type, run.error.message)
```

If runs keep failing with that error, update the deployment with `async_tools: {type: "disabled"}`.